**Setting `CLAUDE_CODE_AUTO_MODE_MODEL` in `~/.claude/settings.json`**

The `env` block of `~/.claude/settings.json` can hold `CLAUDE_CODE_AUTO_MODE_MODEL`, the variable that chooses the classifier model for Claude Code auto mode in v2.1.302 or later. The classifier reviews actions in place of permission prompts. This example selects Claude Sonnet 4.6 by its full model ID:

```json
{
  "env": {
    "CLAUDE_CODE_AUTO_MODE_MODEL": "claude-sonnet-4-6"
  }
}
```